A rollout timeline artifact is the Claude Code team's example of an ephemeral artifact, one made for a short-lived purpose, used to test a hypothesis. An engineer wanted to see where time goes when products roll out, and Claude built the timeline to visualize it. Some bars ran much longer than others, which prompted a hypothesis, but when the engineer asked Claude to check it, it turned out to be false. According to Kevin Martin's December 16, 2026 article, that check was the artifact's only refresh.